Registrars at a museum fix Claude's summaries of artwork loan agreements directly in their collections app. The app overwrites the text and keeps no link to the agreement it came from. The developer hopes to use these fixes to teach the model, and wonders whether the corrected text alone is enough.

For fine-tuning, which retrains Claude on a custom dataset, the examples need two parts. The developer first gathers the cases in which a summary was inadequate. Then, for each case, the dataset holds the original legal document alongside the corrected summary. That pairing lets Claude learn the behavior the museum wants.

In practice, the app should start storing the full loan agreement with every registrar's rewrite, and older fixes should be matched back to their agreements. The training itself can currently be done only through Amazon Bedrock.